**If I get summaries of Claude's thinking, does Claude keep reasoning from that shorter version? And can I estimate my output tokens by counting it?**

No on both counts. With `display` set to `"summarized"` on the Claude API, the `thinking` field contains a summary that keeps the key ideas, and the raw thinking isn't shown. A separate model produces that summary, and the model that did the thinking never receives it. On later requests the API restores the reasoning from the block's encrypted `signature`.

As for counting, output tokens cover the full thinking, not the summary you see. Measuring the summary text therefore won't give you the output token count. Read the response's `usage` for the billed tokens.